**Policy set in several places at once**

Inheriting a fleet of Macs and Windows PCs, sysadmin Rachel discovers that her predecessor pushed Claude Code rules in more than one spot, and she needs to know which ranks above which.

Claude Code checks four sources of managed settings, the organization's policy, in priority order:

1. Server-managed settings rank highest and work on all platforms. They come from the claude.ai admin console or, for gateway sign-ins, a self-hosted Claude apps gateway.
2. The plist on macOS or the HKLM registry policy on Windows ranks high.
3. The file-based `managed-settings.json` ranks medium and works on all platforms.
4. The Windows user registry under HKCU ranks lowest and exists only on Windows.

Rachel should inventory all four. Which of them apply, what a policy helper changes, and how to compose every source are explained under "How Claude Code combines managed sources" in the docs.